An artifact, as the Claude for Manufacturing style guide (`shared/artifact-style.md`) defines it, is a thing the user opens, reads, and saves or forwards. It is never something the plugin filed away on the user's behalf. Since Microsoft 365 is read-only by default, the guide has every deliverable produced in the conversation, and the user places it themselves. A single exception covers the plugin's two live dashboards, Operations and the Quality Register.